`deny_message` is an optional field on the Claude Managed Agents `user.tool_confirmation` event. It tells the model why a tool call was refused, and the text is surfaced back to the agent. It is valid only alongside `result: 'deny'`; the one other value `result` accepts is `'allow'`. TypeScript, beta API:

```ts
await client.beta.sessions.events.send(session.id, {
  events: [{
    type: 'user.tool_confirmation',
    tool_use_id: event.id,
    result: 'deny',
    deny_message: 'Use the staging folder instead.',
  }],
})
```